Marketing emails, website pages and landing pages in HubSpot each have named tools that Claude can be given:

- `manage_marketing_email`
- `get_marketing_email_analytics`
- `manage_website_page`
- `manage_landing_page`

The first two concern marketing email and the last two concern web content. They close the tool list of the HubSpot integration for Claude, shown in the Claude marketplace at claude.com/marketplace/plugins/hubspot.